**No API page in claude.ai Organization settings, is this a bug?**

*I'm trying to create a Compliance Access Key for our Claude Enterprise organization. I can't find the API page at all, and a colleague who can open it sees no compliance scopes when making a key. What is going on?*

Both symptoms trace back to the same two possible causes. The first is the role: the signed-in account may not be allowed to create Compliance Access Keys, which takes the organization's primary owner or an organization owner. The second is that nobody has enabled the Compliance API for the organization yet.

Check the role first. If it is right, get the Compliance API enabled, then return to **API** under **Organization settings** and try creating the key again.